Marta, an analyst on a Windows laptop, is setting up a Python project for an agent that will repair her reporting scripts. She creates an isolated environment, tries to switch it on, and PowerShell refuses to run the script, citing an execution policy.

She is installing the Python Claude Agent SDK with pip, and on Windows that takes three PowerShell commands, which create a virtual environment, activate it and install the package:

```powershell
py -m venv .venv
.venv\Scripts\Activate.ps1
pip install claude-agent-sdk
```

Her error comes from the second line. When PowerShell blocks `Activate.ps1` with an execution policy error, the fix is to run this command first:

```powershell
Set-ExecutionPolicy -Scope Process RemoteSigned
```

Marta then repeats the activation and continues with `pip install claude-agent-sdk`. The extra command is needed only when that error appears.